A freelance web designer pays for Claude Pro and runs Claude Code from that same account on weekends. A client who works with the Anthropic API tells her that Anthropic doesn't train on what people send, and she assumes the statement covers her too.

That assumption skips a distinction. Anthropic's default of not using inputs or outputs to train its models is stated for its commercial products, such as Claude for Work and the Anthropic API. Even there, feedback or bugs that a user explicitly reports, and data a user chooses to allow, may be used for training.

Claude Free, Pro and Max are consumer products, and a separate Anthropic Privacy Center article covers them. That consumer article also applies when accounts on those plans use Claude Code. Since her coding sessions run through a Pro account, she should read the consumer article instead of relying on the commercial default.